A school district's transport assistant answers parents' questions about bus delays by calling a custom tool that sends them a text message. After the tool reports success, the code copies the model's closing words into a dispatcher log. On Claude Opus 5.6, that logging step occasionally fails even though the parent received the message.

The code assumes that every Messages API response contains a `text` block. When Claude Opus 5.6 answers through a tool, such as one that messages the user, its response to the tool result might have no `text` block.

Check that the block exists before reading it. In the transport assistant, the logging step should look for a `text` block, record it when there is one, and otherwise continue normally. The message that went to the parent through the tool can serve as the log entry in that case.